**Which cloud identities can authenticate to the Claude API without a key?**

*We run on AWS, Google Cloud and Azure. Can our workloads use their native identities to call the Claude API directly?*

Yes, through Workload Identity Federation, which exchanges a signed JWT from your identity provider for a short-lived Anthropic access token. The token source depends on the cloud:

- **AWS:** STS web identity tokens, or projected service-account tokens on EKS.
- **Google Cloud:** identity tokens signed by Google and obtained from the metadata server.
- **Microsoft Entra ID:** Managed Identity via the Azure Instance Metadata Service (IMDS), and Entra Workload ID on AKS.

This covers workloads that call the Claude API directly. Calling Claude through a cloud platform's own endpoint uses that platform's credentials.